**No compaction entry in usage, though my history contains a summary**

*Q: Odd one. My messages include a `compaction` block from several turns back, yet recent responses list only `message` iterations. Is the API hiding a charge, or ignoring my summary?*

Neither. In the Claude Messages API, with the threshold compaction beta (`compact-2026-01-12`), a `compaction` entry shows up in `usage.iterations` only when that specific request triggers a new compaction. Sending back a `compaction` block you received earlier just re-applies the existing summary, which carries no additional compaction cost. On those requests the top-level `usage.input_tokens` and `usage.output_tokens` are accurate. You will see a `compaction` entry again the next time input tokens reach the trigger and a fresh summary is written; for that request, sum the whole `iterations` array.